**Am I right that if a vendor quotes a price for the whole lot, Claude for Manufacturing won't divide it out into a per-piece price on the bid record?**

Yes. Under the "Map, never normalise" rule in the plugin's `supplier-quote-request` skill, a lot price is not a unit price. The skill's example is a quote of "$410 for 200": those words go in the `as_quoted` field, and `unit_price` stays null. Dividing it would be the normalising work that the mandated bid format exists to remove. Tooling gets similar treatment. When a supplier folds tooling into the piece price, the record says:

```
tooling_in_unit_price: true
```

It does not record a tooling price of zero.